**The app restarted on Windows but kept its old version**

Ravi, a desktop technician at a university, watches Claude Desktop close by itself on a Windows machine, return on the same version as before, and show the update prompt again. The third-party (3P) deployment has `disableAutoUpdates` set and `installedUpdateEnforcementEnabled` set to `true`, which restarts `.msix` installs automatically and switches them to the newest version on the device.

Windows can refuse that switch. When it does, Claude Desktop comes back on the version it had and shows **Relaunch to update** again. Leaving the app open and waiting won't bring a second automatic attempt: Claude Desktop doesn't try the switch again by itself until it next starts, such as after someone quits and reopens it, or until a newer version is installed. Ravi quits and reopens the app so that it can try again.